**Q: I've run plenty of test suites, and my understanding is that a plain console log can't show which individual tests ran the way JUnit XML can. Does the code-modernization verify step treat them that way?**

It does. In the code-modernization plugin's `modernize-verify` command for Claude Code, only the XML lists each test, so only the XML can show that a business rule's test ran. A raw log gives counts. Claude keeps JUnit-style XML wherever the runner can write it: Maven's `target/surefire-reports`, `pytest --junitxml=<file>`, `dotnet test --logger "junit;LogFilePath=<file>"` or `trx`, `jest-junit`, and `gotestsum --junitfile <file>`. The raw output is kept either way, with `$system` as the system name:

```
<test command> 2>&1 | tee analysis/$system/equivalence/<suite>.test-output.txt
```